**Q: I learned that the Claude API throws away old thinking once a tool call is done. On Claude Sonnet 4.6 it seems to stick around. What gives?**

What you learned describes models that strip previous thinking blocks, such as Claude Haiku 4.5. Claude Sonnet 4.6 and later Sonnet models keep previous thinking blocks by default, as do Claude Opus 4.5 and later Opus models and Claude Haiku 5.5, among others.

On a model that keeps them, the thinking block from a completed tool use cycle remains in context when the next `user` turn starts. It counts toward the context window and is billed as input tokens in later requests. To remove it, use thinking block clearing, a context editing strategy for managing thinking blocks from earlier turns.